**A user is waiting. Can I finish a paused batch turn with a live call?**

*One request in my overnight Claude batch paused, and now someone wants that answer immediately. I have the token. Why not post it to `/v1/messages` and skip another batch?*

That request might fail. Under Resumable Messages, the beta feature (header `resumption-2026-10-08`) that continues a paused turn from a resumption token, a turn should be resumed on the endpoint where it paused. Moving it between a Message Batch and `/v1/messages` can produce the error `resumption_token_unusable`. The risk exists in both directions, and the failure is possible rather than certain, so one successful test proves little. A turn that paused in a batch belongs in a new batch. Storing the originating endpoint next to each token makes the routing simple.